Users of Leila's language-tutoring app complain that they stare at a spinner after sending a sentence. The app calls the Claude API, and Leila already has an eval, a set of tests that measures the quality of the app's answers. She wants to cut the wait and has to work out which part of her code causes it.

Claude Code 2.1.319 added a command for this job. In a Claude Code session in her project, she runs:

```
/claude-api latency-optimize
```

The command does two things. It finds where her Claude API code makes people wait, and it tries faster settings against her eval. Because the faster settings are tried against the eval she already has, the speed work is tested on her own cases.